A sales-operations agent draws on three outside systems: a customer database, a quoting tool and a document store. Reps occasionally report that quotes are unavailable, and the developer wants the interface to show which system is at fault. Her current workaround pings all three from a separate script.

Claude Managed Agents (beta) reports this inside the session. Each system is attached as a Model Context Protocol (MCP) server, declared with a unique `name` in the agent's `mcp_servers`. If one of them can't be reached or refuses the credential it was given, the session still starts and emits a `session.error` event. The event includes `mcp_server_name`, which identifies the affected server, and a `retry_status`. Java and PHP call these `mcpServerName` and `retryStatus`; C# uses `McpServerName` and `RetryStatus`; Go uses `MCPServerName` and `RetryStatus`. Her interface can read the server name from the event and flag that system.